`.AsFooVariant()` is the naming pattern for variant-specific conversion methods on response unions in the Anthropic Go SDK, with `FooVariant` as a placeholder. Such a method turns the flattened union struct into that variant. Some unions also provide `.AsAny()`, which pairs well with a Go type switch; it isn't present on every union. The `animal`, `Dog` and `Cat` names below are illustrative.

```go
switch variant := animal.AsAny().(type) {
case Dog:
	fmt.Printf("dog: %+v\n", variant)
case Cat:
	fmt.Printf("cat: %+v\n", variant)
default:
	panic("unexpected type")
}
```